**I skimmed the compliance-tracking skill in Anthropic's Operations plugin a while back, and I remember continuous improvement being tied to ISO 27001. Did I get that right?**

You did. In the skill's table of common frameworks, continuous improvement is one of three key requirements given for ISO 27001, alongside risk assessment and security controls. The skill states the framework's focus as information security. Of the five frameworks in that table (SOC 2, ISO 27001, GDPR, HIPAA and PCI DSS), ISO 27001 is the only one whose row mentions continuous improvement. The file is `operations/skills/compliance-tracking/SKILL.md` in the anthropics/knowledge-work-plugins repository.